# The Messages tool runner and its traced requests

The Messages tool runner is a helper in the Anthropic SDK with two jobs: running your tools and sending their results back to Claude. When its work is traced with OpenTelemetry, each request it makes is recorded at two levels. The SDK emits a CLIENT span called `anthropic.messages.create`, and inside it sits a SERVER span from the Claude API that carries the identical name. The client half requires SDK tracing to be set up, so both SDK tracing and API tracing are needed to see the pair in one trace.